`beta:` at the start of an `ant` command, as in `ant beta:worker`, is more than a naming convention. In the Anthropic CLI, the prefix causes the appropriate `anthropic-beta` header to be set automatically. The developer does not have to supply the header value, and this is one of the conveniences that `ant` offers over calling the Claude API with `curl`.